**Q: Duvo plugin for Claude: any way to act on many cases at once?**

Yes. Managing case queues is one of the jobs that the Duvo plugin's Claude marketplace listing names, and three of its case tools are bulk operations:

- `bulkReprocessCases`, for reprocessing cases
- `bulkUpdateCasePriority`, for changing case priority
- `bulkUpdateCaseStatus`, for changing case status

Two more case tools appear alongside them: `createCases` for creating cases and `assignCaseLabels` for assigning labels to them. The plugin works with a Duvo workspace that you connect to Claude.